**Rolling out Claude Code on Google Cloud to several developers**

In a team rollout of Claude Code with Claude Models on Google Cloud (Anthropic managed), every developer signs in individually by running `gcloud auth application-default login` on their own machine, and every developer receives the `roles/claude.user` IAM role on the Google Cloud project. The shared provider configuration is an `env` block with three variables, filled in with the team's IDs:

```json
{
  "env": {
    "CLAUDE_CODE_USE_ANTHROPIC_GOOGLE_CLOUD": "1",
    "ANTHROPIC_GOOGLE_CLOUD_PROJECT": "my-project-id",
    "ANTHROPIC_GOOGLE_CLOUD_WORKSPACE_ID": "wrkspc_01ABCDEFGHIJKLMN"
  }
}
```

That block goes onto each machine in a managed settings file.